Dmitri runs a lab's data dashboard and wants three separate panels: what Claude decided to run, the raw printed output, and the written explanation. He already passes the code execution server tool, which runs Claude's Python in an Anthropic-hosted sandbox, and needs to pull the pieces apart. In the Anthropic Python SDK he loops over the response's `content` and branches on `block.type`:

```python
response = client.messages.create(
    model="claude-opus-5",
    max_tokens=1024,
    tools=[{"type": "code_execution_20260120", "name": "code_execution"}],
    messages=[{"role": "user", "content": "Calculate the mean of [4, 8, 15, 16]"}],
)

for block in response.content:
    if block.type == "server_tool_use":
        print(block.name, block.input)
    elif block.type == "bash_code_execution_tool_result":
        print(block.content.stdout)
    elif block.type == "text":
        print(block.text)
```

Here `client` is `anthropic.Anthropic()`. The `server_tool_use` block supplies the call for the first panel, `bash_code_execution_tool_result` supplies the sandbox output through `block.content.stdout`, and `text` supplies the answer through `block.text`.